**Decision record: why our custom-tool agent doesn't use the Helm chart**

*Context.* Our agent runs on Claude Managed Agents with `claude-sonnet-5-6`, one of the supported models. The product is in beta on both the Claude API and Claude Platform on AWS, under the beta header `managed-agents-2026-04-01`. We host the sandboxes ourselves, and the agent depends on two features: memory stores and custom tools.

*Requirement.* Sessions get different resource limits and network controls, and each needs a clean filesystem. That points to the sandbox-per-session pattern, which starts a fresh sandbox for every session.

*Options.* The pattern has three setups.

1. Anthropic's `cma-sandboxes` Helm chart. A dispatcher claims work and starts one pod per session on a Kubernetes cluster.
2. A spawn script. The `ant` CLI claims work and then calls our script, which can launch a sandbox on any platform.
3. The SDK poller. Code that we write both claims the work and launches the sandbox.

*Evaluation of the chart.* We already operate Kubernetes, so the chart was the first candidate. Its sandbox pods run the `ant` CLI worker. Memory stores work in them with the default sync settings, which covers our first dependency. Custom tools are not supported in them, which fails the second.

*Decision.* The chart is ruled out for this agent. The next step is to check how a spawn script and the SDK poller each handle custom tools, and to choose between them. An agent of ours that uses memory stores and no custom tools could still run on the chart.